Monitoring, paging and the code host are the three connections to make when a team wants Claude to investigate the alerts that page its on-call engineer. The place to work is the on-call channel, and the product to add there is Claude Tag. With Claude Tag in that channel and those three tools connected, the team can go on to turn on proactive replies and send Claude its standing instruction, so that paging alerts tagging @Claude are picked up and diagnosed in their threads.